**Getting `Its agent definition was not restored`, folder not trusted. Fix? Do I have to restart the lead?**

No restart is needed. Claude Code shows this notice when it brings back a stopped agent team teammate without its subagent definition, here because the definition file's folder has no saved trust. To fix it:

1. Find the folder's name in the `--debug` log.
2. Run `claude` in that folder.
3. Accept the trust dialog.

Claude Code re-applies the definition the next time it brings the teammate back, and the lead session can keep running throughout. Use the folder the log names, because trusting a parent folder doesn't count. The step is yours to take: the notice tells Claude not to change trust settings on the user's behalf.